The search outage at Kenji's recipe website ended yesterday. As head of engineering, he wants a written review that explains what went wrong and leads to fixes, without turning into an argument about whose fault it was.

Phase 4 of the incident-response skill in Anthropic's Engineering plugin is built for this stage. Called Postmortem, it follows Triage, Communicate and Mitigate, and it produces a blameless postmortem document, one that focuses on systems and processes rather than individuals.

The phase includes three further pieces. A timeline reconstruction lays out the events of the incident. A root cause analysis uses the 5 whys, which asks why the symptom occurred and then asks why of each answer until the root cause is reached. Action items are listed with owners, so each fix has a named person.

Kenji generates it from the incident data with:

```
/incident-response postmortem
```